A paraplanner wants every trade and transfer in a client's account "since the spring meeting." She has a starting point in mind and no particular stopping point.

The Schwab tool for this, `schwab-as-list-transactions`, does not accept a window with one side open. It refuses `filterStartDate` without `filterEndDate`, and it refuses `filterEndDate` without `filterStartDate`.

The Schwab read rules in Anthropic's Claude for Financial Advisors plugin leave Claude two valid choices: supply both dates, or supply neither and get the tool's default window. For the paraplanner's request, the start is the meeting date, so Claude has to pair `filterStartDate` with a `filterEndDate`. Sending only the meeting date would be refused.